**What makes a new S3 bucket selectable for workspaces**

Passing Anthropic's check comes before choosing a bucket for any workspace. With customer-owned storage in Enterprise Frontier Safeguards (EFS, beta), Anthropic looks at three things in your AWS account: the bucket, its key, and the roles for Sealed Safety Data. Problems come back as a list of items to fix. After a pass, you select the bucket separately in every workspace that should store its data there. In the Claude Console, you run this check from the **Connect storage** dialog by clicking **Test setup**.